Porting end-customer attribution from the Claude API to Amazon Bedrock changes where the `uprof_` user profile ID travels. The `anthropic-user-profile-id` header is not the Bedrock mechanism, and the ID moves into the request body at the top level. Support isn't universal either: a Bedrock model or endpoint that doesn't accept the ID can answer with a 400 error, so add it conditionally. Bedrock has no profile endpoints. Create profiles in a Claude API or Claude Platform on AWS organization and link your AWS account to it first. The body field is named `user_profile_id`.